An operations manager at a translation agency needs Claude API spending for the first week of August and nothing else. Her current habit is to pull a wide range and delete the extra rows by hand.

Her team's existing integration uses the legacy Get Cost Report endpoint, `GET /v1/organizations/cost_report`, which can set the range itself. The required `starting_at` query parameter takes an RFC 3339 timestamp and returns time buckets that start on or after it. Each bucket is snapped to the start of the minute/hour/day in UTC. The optional `ending_at` timestamp keeps only buckets that end before it.

```bash
curl -G https://api.anthropic.com/v1/organizations/cost_report \
    -H 'anthropic-version: 2026-10-21' \
    -H "Authorization: Bearer $ANTHROPIC_API_KEY" \
    -d 'starting_at=2025-08-01T00:00:00Z' \
    -d 'ending_at=2025-08-08T12:00:00Z'
```

The bucket for August 7 ends at midnight UTC on August 8, before that `ending_at`, so it is included. New integrations should use `GET /v1/organizations/analytics/cost`.